Lena has written her first MCP server in Python, a set of tools for checking a library's opening hours. She starts the server in one terminal and then hunts for some way to attach a testing tool to the running process.

With the MCP Inspector, the testing tool from the maintainers of MCP, she doesn't start a local server separately. She gives the Inspector the command that starts the server, and the Inspector launches the server itself and talks to it over MCP, just as Claude Code does. For a Python MCP server, that command is `python` followed by the path to the server's file:

```bash
npx @modelcontextprotocol/inspector python path/to/server.py
```

Lena needs to run this in the virtual environment where she installed the MCP Python SDK.